To set a newly covered company against its peers on size, valuation and operating performance, one template from Anthropic uses these columns: company, ticker, market cap ($B), EV/Revenue 2024E, EV/Revenue 2025E, EV/EBITDA 2024E, EV/EBITDA 2025E, revenue growth and EBITDA margin. Each enterprise value (EV) multiple therefore appears for two estimate years. The peers are listed at the top, with the covered company at the bottom. This is the comparable companies table in the initiating-coverage skill's equity research report template, found in the anthropics/financial-services GitHub repository.